**Which IAM roles does Anthropic need on our EFS key?**

*Key's created in Cloud KMS. Is encrypt/decrypt enough, and who gets it?*

Two roles are needed. For a platform running Enterprise Frontier Safeguards (EFS, in beta) on Claude models on Google Cloud, the EFS key service account gets both `roles/cloudkms.cryptoKeyEncrypterDecrypter` and `roles/cloudkms.viewer`:

```bash
gcloud kms keys add-iam-policy-binding KEY \
  --project=KEY_PROJECT_ID --keyring=KEY_RING --location=LOCATION \
  --member=serviceAccount:cmek-service@pinnacle-antfort-ar-us.iam.gserviceaccount.com \
  --role=roles/cloudkms.cryptoKeyEncrypterDecrypter

gcloud kms keys add-iam-policy-binding KEY \
  --project=KEY_PROJECT_ID --keyring=KEY_RING --location=LOCATION \
  --member=serviceAccount:cmek-service@pinnacle-antfort-ar-us.iam.gserviceaccount.com \
  --role=roles/cloudkms.viewer
```

The address shown contains `ar-us`. Each region the key serves needs its own pair of bindings, with `ar-us`, `ar-eu`, or `ar-global` in the member address. A key shared by `us` and `eu` therefore takes four commands.